**Global config flag for Claude refusal fallback, or per request?**

Per request. Fallback, which resends a request to another model after a safety classifier declines it with `stop_reason: "refusal"`, should be set on the Claude API request itself.

The trouble with a shared flag or a cached setting is drift. The value can change or go stale, and a request then goes out with no fallback covering it. Nothing raises an error when that happens. The refusal itself is also an HTTP 200 response, so it doesn't appear in your error rates either. Putting the fallback on the request avoids depending on shared state that might no longer hold the value you expect.